A request for a non-existent resource produced different error codes depending on which Model Context Protocol (MCP) SDK the server was built with. Python returned a generic `0`, Kotlin returned `-32603` (INTERNAL_ERROR), and TypeScript returned `-32602` (InvalidParams). The C#, Rust, Java, Go and PHP SDKs used the custom RESOURCE_NOT_FOUND code `-32002`. That made four codes across 8 SDKs with built-in resource handling. These figures describe the SDKs as surveyed in SEP-2164, the MCP proposal created on 2026-01-28.